External Storage stays in Terraform state when a destroy, or a change that would replace the storage, fails because the storage is in use. The cause is the Anthropic API, which refuses to delete storage in use, and the failure carries the API's own message. This applies to `anthropic_beta_external_storage` in the Anthropic Terraform provider, which stands for a storage bucket in the organization's own cloud account.